Tier 4 of the Claude for Manufacturing plugin's access ladder is a read-only database view or replica. It is often the only path for on-prem legacy systems, and sometimes better than the API because it exposes history the API doesn't. Work runs against the view or replica, never directly against the live production database, and never without sign-off from the customer's DBA (database administrator). The reason given is that a badly scoped query against a production ERP database "is a plant outage, not a bug." The DBA creates the view, and schema-wide access is not requested.